A screenplay-feedback tool shows Claude's notes as they arrive, and its developer is chasing two kinds of cut-off. Some responses die after a long silence. Others stop at 30 seconds although text was still coming.

Two separate limits in the Anthropic Java SDK explain this. The first is an idle limit: a stream (a response delivered in pieces) that has started fails when 5 minutes pass with no data. To change it, pass this value as the streaming request's `timeout`:

```java
Timeout.builder().read(Duration.ofMinutes(15)).build()
```

Using `Duration.ZERO` for the read limit removes it entirely.

The second is a timeout for the whole request. A plain `timeout` such as `Duration.ofSeconds(30)` ends any stream that lasts longer than that duration, so it has to be lengthened or dropped for the screenplay requests.